Viktor, an Owner, is about to put a powerful credential on every Slack channel starting with `eng-`. A colleague points out that many people at the company can rename channels.

That matters for a Claude Tag channel rule, which grants its bundle of access in every matching channel Claude is in, now or in the future. Anyone who can rename a channel can move it into or out of the pattern. Renaming a channel into the pattern also lets Claude use the bundle's federated connections there, unless the channel includes a guest or is shared outside its workspace.

Viktor should keep elevated credentials out of broad patterns like `eng-*`. For name shapes that should never carry access, he can add a blocked channel pattern. A blocked channel stays off-limits whatever rules match it, except in some Enterprise Grid setups.